**Restricting a self-hosted server to the models your agents name**

To keep a substitute model from replying when a safety classifier declines a request, turn off model fallback on your self-hosted Claude Managed Agents server. The trade-off is that the turn finishes with a refusal, just as it does on `bedrock`, `vertex`, `foundry` and `gateway`. On the `anthropic` inference provider, you turn fallback off by giving `inference.model_fallback` the value `false` and then applying the change. If the server later moves to another provider, take the setting out first, since no other provider accepts it.